**Q: I've done the virtual mic in Zoom's Video SDK. I expect injecting custom video follows the same lifecycle of storing a sender, starting, stopping and cleaning up. Does it?**

It does, with some additions. A virtual video source implements `IZoomVideoSDKVideoSource`, as shown in the Video SDK Linux guide from the Zoom plugin for Claude. `onInitialize` receives an `IZoomVideoSDKVideoSender*` to store, along with a vector of `VideoSourceCapability` values and a suggested capability. `onStartSend()` and `onStopSend()` start and stop sending frames, and `onUninitialized()` resets the stored sender to `nullptr`. The extra callback is `onPropertyChange`, which signals a resolution change.

```cpp
class VirtualVideo : public IZoomVideoSDKVideoSource {
public:
    virtual void onInitialize(IZoomVideoSDKVideoSender* sender,
                             IVideoSDKVector<VideoSourceCapability>* caps,
                             VideoSourceCapability& suggest) override {
        video_sender_ = sender;  // Store for sending
    }
    virtual void onStartSend() override {
        // Start sending video frames
    }
    virtual void onStopSend() override { /* Stop sending */ }
    virtual void onPropertyChange(...) override { /* Resolution changed */ }
    virtual void onUninitialized() override { video_sender_ = nullptr; }

private:
    IZoomVideoSDKVideoSender* video_sender_ = nullptr;
};
```